# Decision guide: which email agent UI example to start from

The UI State and Components Specification for the email agent demo in `anthropics/claude-agent-sdk-demos` is a TypeScript design spec, so its examples are blueprints and not shipped features. In each one, listeners update stored state from email, components display the state in the chat, and actions change or export it. Pick by what you want to track.

**Money from receipts and invoices: Financial Dashboard** (`financial_dashboard`). It begins as `{ expenses: [], income: [], categories: {}, monthlyTotals: {} }`, and `finance-email-tracker.ts` extracts entries automatically. Views include a monthly spending chart, a category pie chart and a transaction table. Actions add an expense, re-categorize one, or export to CSV.

**Deliveries: Package Tracker** (`package_tracker`). Choose it when one kind of email creates an item and another updates it: `shipping-notification-listener.ts` adds packages from shipping emails, while `delivery-update-listener.ts` reads carrier emails for status. It offers timeline, map and list views, with actions to mark delivery, report a missing or damaged package, or enter a tracking number manually.

**Work to be done: Task Board** (`task_board`). Its state is `{ tasks: [], columns: { todo: [], in_progress: [], done: [] } }`, and `task-extractor-listener.ts` pulls tasks from emails that contain action items. It renders as a drag-and-drop Kanban board, an Eisenhower matrix or a Gantt-style timeline, and actions create, move, prioritize and complete tasks.

**People: Contact Relationship Tracker** (`contact_tracker`). Starting from `{ contacts: {} }`, it is updated by `contact-tracker-listener.ts` for each email sent or received. Components show an interaction timeline, a frequency heatmap and a relationship graph. Actions attach notes, set follow-up reminders and adjust a contact's importance.